**Annotated listing: a `messages.parse` call for Claude, read from top to bottom**

The program below uses the Anthropic Python SDK and structured outputs, the Claude API feature that holds a reply to a JSON schema supplied in the request. Numbered comments point to the notes underneath.

```python
from pydantic import BaseModel  # 1

client = Anthropic()  # 2


class Payload(BaseModel):  # 3
    message: str


class APIError(BaseModel):
    code: str
    detail: str


class Metadata(BaseModel):
    request_id: str


class APIResponse(BaseModel):  # 4
    status: str
    data: Payload
    errors: list[APIError] | None = None
    metadata: Metadata


response = client.messages.parse(  # 5
    model="claude-opus-5-6",
    max_tokens=1024,
    output_format=APIResponse,
    messages=[
        {
            "role": "user",
            "content": "Write an API response: request req_2abc3def has an invalid email.",
        }
    ],
)

print(response.parsed_output)  # 6
```

1. Pydantic's `BaseModel` is the parent of every class that describes part of the response body.
2. `Anthropic()` builds the SDK client that sends the request.
3. Three small classes come first. `Payload` holds one string, `message`. `APIError` holds two, `code` and `detail`. `Metadata` holds `request_id`.
4. `APIResponse` assembles them and mixes three kinds of field: a plain string (`status`), nested objects (`data` and `metadata`), and a list of nested objects (`errors`). Look at the right-hand side of each line: `errors` alone has a default value, `None`, and the other three are declared with no default.
5. `client.messages.parse` receives the model ID `claude-opus-5-6`, a `max_tokens` of 1024, the class itself as `output_format`, and one user message describing request `req_2abc3def` and its invalid email.
6. The structured result sits on `parsed_output`, an attribute of the object that `parse` returns, so that attribute is what gets printed.